**Connector result is just a path and a few lines. Pagination bug?**

No, and further pages won't add the rest to that call. Claude Compliance API transcripts of local sessions, the sessions that Claude Enterprise users run on their own machines, don't return connector text with the connector call when that text was kept in a file.

You'll notice it on both sides of the call. In the `input`, only a reference to the file appears. In a saved result, only the file's path and a short preview appear. What `GET /v1/compliance/apps/sessions/local/{session_id}/messages` gave you is the expected output for that case, so don't treat the preview as the file's full text.